# Recipe: two small Ruby helpers for Claude API cache accounting

These helpers work on response objects from the Claude Ruby SDK when prompt caching, the reuse of a stored prompt prefix, is turned on.

## Helper 1: total prompt size

`input_tokens` is easy to mistake for the prompt length. On a cached request it covers only the uncached remainder billed at full price, so tokens written to cache and tokens read from cache must be added.

```ruby
def prompt_size(response)
  usage = response.usage
  usage.input_tokens +
    usage.cache_creation_input_tokens +
    usage.cache_read_input_tokens
end
```

Use this sum wherever the application displays or logs how large a prompt was.

## Helper 2: a repeatable cache check

Pass a block that builds and sends one request through the application's real prompt-assembly code. The helper runs it twice and fails if the repeat reads nothing from cache.

```ruby
def assert_cache_hit
  yield
  second = yield
  reads = second.usage.cache_read_input_tokens
  raise "no cache read on repeated request" unless reads > 0
end
```

Calling it from the integration suite catches caching regressions automatically. Monitoring the `usage` fields achieves the same goal, and either approach is preferable to looking once during setup.

## The read count in other SDKs

| Language | Expression |
|---|---|
| Ruby, Python, TypeScript, Rust | `response.usage.cache_read_input_tokens` |
| PHP | `$message->usage->cacheReadInputTokens` |
| Go, C# | `resp.Usage.CacheReadInputTokens` |
| Java | `.usage().cacheReadInputTokens()` |

Java is the one entry written as method calls. PHP uses camel case, while Go and C# capitalize the first letter as well.